Owen, a software developer turned law student, listed a connection to his document storage in a settings file. During setup he sees a hollow circle beside it where he expected a check mark, and he suspects a bug.

The circle is intended behavior. When probing connectors, the cold-start-interview skill of the law-student plugin, in Anthropic's claude-for-legal repository, tells Claude to report ✓ only if an MCP tool call actually succeeded. A connector that is configured but untested is marked ⚪, together with a one-line how-to for confirming it. The skill forbids reporting ✓ based on `.mcp.json` declarations alone, because "that misleads users into thinking something is wired up when it isn't." Owen's entry shows only that the connector was declared. He can follow the one-line how-to and then probe again with `/law-student:cold-start-interview --check-integrations`.